At a public aquarium, an agent can request a dose change in a tank. The dispatcher's logic is "run it unless it was denied", so a permission value that nobody anticipated would go straight to the pumps.

The TypeScript reference custom tool loop for Claude Managed Agents runs a tool only on an explicit allow:

```typescript
function nextStep(call: ToolCall) {
  const state = states.get(call.id) ?? call.evaluated_permission;
  if (state === "ask") return confirm;
  if (call.type !== "agent.custom_tool_use" || state === "deny" || state === "closed") return;
  if (state === "allow") return run;
  return () => Promise.reject(new Error(`Not running ${call.id}: its permission is ${state}`));
}
```

State learned from events wins, with the call's `evaluated_permission` as the fallback. `"ask"` leads to `confirm`, the approval step, for any call type. `run`, which executes the app's tool, applies only to an allowed `agent.custom_tool_use`. Other call types and denied or closed calls get no step. Any other value on a custom call rejects.